Priya runs a small bookkeeping practice and pays for a hosted tool whose vendor sent her setup notes for Claude. The notes say to pick "Sign in now", but her screen shows "OAuth" instead, and she wonders whether she is in the wrong place.

She is in the right place. The **Add custom connector** dialog in Claude, which connects Claude to a remote MCP (Model Context Protocol) server by its URL, comes in more than one form. The forms name some authentication settings differently, and **OAuth** and **Sign in now** are the same choice. Priya should use whichever name her dialog shows.

For the server URL, she enters the HTTPS address where the vendor's server accepts MCP requests, an address shaped like this:

```
https://mcp.example.com/mcp
```

Custom connectors allow connections to unverified services, and Claude can access and perform actions within them.